**Q: I'm halfway through writing mock data for a workshop breakout. I assume I need placeholder files for every tool category or the run blows up?**

Placeholders aren't needed. In anthropics/agent-sdk-workshop, the hands-on workshop materials for the Python Claude Agent SDK, every tool category's data files are optional. A tool category is a bundle of `@tool`-decorated functions defined in `02-breakouts/_shared/tool_library.py`, and its tools are backed by static JSON. When a data file is missing, the tools return empty results gracefully instead of crashing.

This means an empty result can simply point to a file that hasn't been written yet. The files you do write for your breakout (an exercise where attendees assemble pre-built tools and sub-agents into an agent) should match the shapes described in `freeform/data/README.md`.